References vanished from a wine shop's pairing assistant the day its developer added "Reply with only JSON" to the prompt. The tasting notes were still being sent to `claude-opus-5-6` through the Messages API exactly as before.

Those notes travel as `search_result` blocks, the content type that lets Claude cite a developer's own text. With `"citations": {"enabled": true}` set on them, supported models such as `claude-opus-5-6` cite the blocks automatically. No special prompting is needed: the shopper's question is enough, and citations appear on the response text blocks that draw on the notes.

The exception explains the symptom. When a prompt asks for only JSON, the response might contain few or no citations. For the shopper-facing chat, the developer drops the JSON-only instruction and simply passes along the question, such as "What goes with grilled salmon?", together with the blocks.